Anders, a team lead at a travel booking company, keeps reminding colleagues to stop Claude Code from reading their projects' `.env` files. He would rather put that rule into the organization's defaults once.

The Claude API endpoint `POST /v1/organizations/claude_code/managed_settings/rbac_group_default` sets the RBAC group default Claude Code managed settings, and this curl call stores a rule that denies reading `./.env`:

```bash
curl https://api.anthropic.com/v1/organizations/claude_code/managed_settings/rbac_group_default \
    -H 'Content-Type: application/json' \
    -H 'anthropic-version: 2026-10-21' \
    -H 'anthropic-beta: ce-claude-code-managed-settings-2026-10-06' \
    -H "Authorization: Bearer $ANTHROPIC_API_KEY" \
    -d '{"settings": {"permissions": {"deny": ["Read(./.env)"]}}}'
```

The `settings` object replaces any stored document, so if defaults already exist, Anders must include them in the same body. `$ANTHROPIC_API_KEY` has to hold an organization-level Admin API key with the `write:claude_code_managed_settings` scope. The Claude Code Managed Settings API is in beta and available to Claude Enterprise organizations only, and an organization not enabled for the beta receives `404`.